**How long should I keep monitoring after enabling IP allowlisting on our Claude org? Is one afternoon enough?**

An afternoon can miss jobs that run only daily or weekly, so keep watching until those have run too. In all your applications, look for 403 `permission_error` responses. The Messages API, for example, returns this message to an unlisted address:

```
Your IP address isn't in this organization's allowed range.
```

When you find one, add the address that you missed, then save and confirm. A Claude Enterprise organization needs a human check as well: ask users on each network to confirm that they can still open Claude. Changes to the allowlist, which is in beta, can take up to 15 minutes to apply.